**Q: It's Apache-licensed and on GitHub, so I assume I can fork Claude's Foundation Models package, add an improvement and send it upstream like any open-source project?**

Not during the beta. Anthropic is not accepting external pull requests for Claude for Foundation Models, its Swift package for Apple's Foundation Models framework, while the beta period lasts. The channel that is open is GitHub issues: bug reports are welcome in the issue tracker of the `ClaudeForFoundationModels` repository (https://github.com/anthropics/ClaudeForFoundationModels). So if your change fixes a defect, write up the defect as an issue rather than opening a pull request. The Apache 2.0 license is accurate; the limit is only on outside contributions being merged during the beta.